The "Resume this conversation?" dialog in Claude Code can appear on Pro, Max, and Ultra plans when you resume a session, which is a saved conversation tied to a project directory. The dialog shows an estimate: the share of your 5-hour usage limit that the saved conversation alone would use. Usage you have already spent is not included in that figure.